A custom OpenTelemetry collector configured for Claude for M365 can hold traces of what Claude did in each turn, including steps that failed. When Office crashes or hangs during a session, an admin searches the collector for traces at the time of the problem, using the time the user reported. The collector is the final record in the investigation order, checked after the Office Telemetry Log.